# Listing Campaigns or Reviewing One: Two Views in the FINNY Connector

The FINNY connector for Claude offers two ways of looking at the campaigns in a FINNY account. One surveys all of them, and the other goes into the results of a single campaign.

| | Campaign list | Campaign results |
|---|---|---|
| Covers | The user's campaigns, newest first | One campaign |
| Shows | Status, channels and launch date for each campaign | People contacted or scheduled, messages sent, opens, replies, clicks and social connections |
| Also offers | Search by campaign name | Rates by channel and by step |

The list suits questions about what exists and where it stands. Someone who wants to know a campaign's status, when it launched or which channels it uses will find the answer there. A name search narrows things down when the user has a specific campaign in mind.

The results view suits questions about outcomes. It presents a campaign as FINNY's campaign page presents it. A user asking how many replies came in, or how the rates for one step compare with those for another, needs this view.

Among the seven tools that the connector provides, two carry campaign names: `list_campaigns` and `get_campaign_performance`. The other five are `get_help_article`, `get_upload_status`, `preview_prospect_upload`, `search_help_center` and `upload_prospects`, whose names point to help articles and prospect uploads.